A publisher checks a backlist of several hundred cookbooks for inconsistent measurements. Today a home-made queue sends each book to a cheap Claude model, and a second script gathers the findings for a stronger model to summarize. The developer would rather have the stronger model direct the work itself.

Multiagent orchestration in Claude Managed Agents is the way to build this. The developer configures an orchestrator agent and the subagents that it can call, and each one has its own model. The orchestrator runs the loop: it plans, dispatches, and synthesizes, while lower-cost subagents do the bulk reading.

The design fits work that fans out across genuinely independent files, documents, or cases, especially more than one context window of it, as with these books. Before committing, the developer should confirm on real books that the pairing beats the same model at lower effort and the next model down running alone.